**Checking a draft manifest with an unusual name**

Priya keeps a draft catalog of her team's plugins in `drafts/team-catalog.json`. She wants to check it before moving it into place, but she wonders whether the checker will treat it as one plugin or as a list of plugins.

Claude Code's `claude plugin validate` command accepts a manifest file as its path. If the file isn't named `plugin.json` or `marketplace.json` and sits outside a `.claude-plugin` directory, Claude Code looks at its fields. It validates the file as a marketplace, the catalog that plugins are installed from, in three cases:

* `plugins` is an array
* both `plugins` and `owner` are present
* the file has a marketplace-only field, such as `owner`, and no plugin-only field, such as `author`

Any other such file is validated as a plugin manifest.

```bash
claude plugin validate drafts/team-catalog.json
```

Priya's draft has a `plugins` array, so it gets the marketplace checks.